Ines runs a small company that sells scheduling software to dental clinics. She uses Claude herself and now wants it inside her own product, working for her customers, and she doesn't know which Anthropic offering is meant for that.

Claude Platform is the one that fits. It exists for building Claude into your own products, and it covers the whole path from a first call through to production. Developers get there with three things: the API, Claude Console, and MCP, which is short for Model Context Protocol and connects Claude to external services. Ines can point her developer to the Claude Platform page on Claude Academy, at academy.claude.com/products/platform, which lists courses for getting started.